An IT administrator whose company uses Box is curious what happens to files when the built-in AI assistant turns them into a slide deck, and how Box's own security staff looked at the feature.

Anthropic's Box case study describes the arrangement for document creation in the Box Agent, which Box built with Anthropic's Skills API. The capability runs under Box's existing Anthropic agreement, which contractually ensures that customer data isn't used for training. The containers that execute skill code are short-lived, lasting only minutes. Requests pass through Box's existing production gateway for large language model requests, to which Box added only file upload and file download. For Box's security team, the review therefore concerned two new data paths and not a new trust boundary.